**A plugin we like bundles a mod we don't trust. Can our policy mod drop the mod's code and keep everything else?**

On Claude Code v2.1.326 or later it can. The `plugin.register` event, which your policy mod receives whenever another mod is about to load, has an `e.provides` field listing the plugin's parts by kind, such as `modules`. Pass `next` a copy of the event with `provides.modules` emptied, and Claude Code loads everything in the plugin except its hooks module:

```javascript
if (e.provides) return next({ ...e, provides: { ...e.provides, modules: [] } })
```

The `if` matters for fleets with mixed versions, since `e.provides` requires v2.1.326. On earlier versions, returning `{ refuse: 'your reason' }` from the hook is what leaves out the hooks module.